**What is the EFS review role on S3 for? Could Anthropic edit the responses we file?**

On Amazon S3, the review role is how Anthropic reads Safety Cases and your Safety Case Responses in your bucket under Enterprise Frontier Safeguards (EFS, beta). Editing is not part of that access: Anthropic's identities can't write or change your Safety Case Responses. They also can't read your Transcripts, the readable copies of prompts and responses written for your team.

A Google Cloud Storage bucket has the same boundaries. Anthropic can read Safety Cases and Safety Case Responses there, but its identities can't read Transcripts or write or change Safety Case Responses.